`default_config` and `configs` are two optional objects on an `mcp_toolset`, the Claude Messages API `tools` entry that configures a remote Model Context Protocol server's tools in the MCP connector (beta). `default_config` holds settings applied to all tools in the set. `configs` holds per-tool overrides: each key is a tool name and each value is a configuration object. A setting in `configs` overrides the matching default for that tool.

```json
{
  "type": "mcp_toolset",
  "mcp_server_name": "example-mcp",
  "default_config": {"enabled": true, "defer_loading": false},
  "configs": {
    "specific_tool_name": {"enabled": true, "defer_loading": true}
  }
}
```